# Comparing the six Zoom Contact Center scenarios in `build-zoom-contact-center-app`

The `build-zoom-contact-center-app` skill in the partner-built Zoom plugin for Claude (anthropics/knowledge-work-plugins repository) lists six high-level scenarios for Zoom Contact Center, with details kept in `scenarios/high-level-scenarios.md`.

| Scenario | Distinguishing detail |
|---|---|
| Agent side-panel app | Stores notes per `engagementId` and survives context switching |
| Browser chat/video campaigns | Launched from web tags |
| Native mobile customer app | Chat, video or scheduled callback |
| Campaign-driven channel selection | Selects among chat, ZVA, video and scheduled callback |
| Rejoin flow | For dropped video engagements on mobile |
| Smart Embed CRM softphone | Uses postMessage event contracts |

One axis of comparison is the identifier used to build a channel item, the second step of the skill's lifecycle pattern. Chat, video and ZVA take `entryId`. Scheduled callback and campaign flows take `apiKey`. The native mobile customer app scenario spans both groups, since its chat and video options fall under `entryId` while its scheduled callback option falls under `apiKey`.

A second axis is platform, which the skill's routing guardrail uses to direct Claude. A user who embeds chat or video widgets on a website is sent to the platform skill `web/SKILL.md`. A user who integrates native SDK binaries is sent to `android/SKILL.md` for Android or `ios/SKILL.md` for iOS. When a project needs Contact Center call-control or queue APIs, the guardrail has Claude chain with the `rest-api` skill.